The Legistry connector includes a research area (Recherche) alongside its bookkeeping, tax and formation functions for German GmbH and UG companies. According to its Claude marketplace listing, Claude can search the commercial register (Handelsregister), tax offices (Finanzämter), notaries, banks, countries and domains. The connector's tool list also contains `check_domain_availability`.